**I added my bucket's details in the Claude Console. At what point can a workspace actually use it?** *Setting up Enterprise Frontier Safeguards on Claude Platform on AWS.*

Once **Test setup** passes. Filling in the **Connect storage** dialog isn't enough on its own.

For Enterprise Frontier Safeguards (in beta), cloud resources are added for the organization, and workspaces select them afterward. Open the Data retention page at `platform.claude.com/data-controls/retention` and select **Organization** at the top. From that view, add your bucket through **Connect storage**. If you want to use your own encryption key, register it there too, under **Encryption keys**. After **Test setup** passes for the bucket, switch from **Organization** to the workspace and pick the bucket in its storage settings.